A site reliability engineer inherits a Zoom event listener that fetches its credential once at startup and never again. She wants to know how long that credential lasts and where the lifetime is reported.

The answer is in the WebSocket guide of the Zoom plugin, part of Anthropic's knowledge-work-plugins repository. The response from Zoom's OAuth token endpoint supplies two fields that the guide uses: `access_token`, the Server-to-Server OAuth token itself, and `expires_in`, its lifetime in seconds, which is usually 3600. The guide's `getAccessToken` function returns them like this:

```javascript
return {
  accessToken: response.data.access_token,
  expiresIn: response.data.expires_in // Usually 3600 seconds (1 hour)
};
```

According to the guide, Zoom access tokens expire after 1 hour, and it says to refresh the token before expiration. A listener meant to run all day needs refresh logic, and `expires_in` tells it when the current token runs out.